**Q: Which `stop_reason` values does a subagent in the Claude orchestration-mode example handle, and how would I spot a cut-off answer?**

The Python subagent loop in the Claude API example has three branches, evaluated after the assistant content has been appended to `messages`:

```python
if response.stop_reason == "pause_turn":
    continue
if response.stop_reason != "tool_use":
    text = "".join(
        block.text for block in response.content if block.type == "text"
    )
    if response.stop_reason == "max_tokens":
        text += "\n\n(warning: subagent response was truncated at max_tokens)"
    return text
```

On `pause_turn` the loop sends another request with that history. On `tool_use` it falls through and executes the requested tools. Any other reason ends the subagent and returns its text blocks joined together. A cut-off answer is visible because `max_tokens` adds the truncation warning to the end of the returned text.